An airport signage company lets Claude test several packages at once. Its developer is sketching what the program has to remember between API requests so that it can start jobs, name them afterward and shut them down.

For async tools on the Claude Messages API, where slow calls run in the background, Anthropic's Python example keeps that state in four objects:

```python
import threading
from concurrent import futures

executor = futures.ThreadPoolExecutor()
running: dict[str, futures.Future[str]] = {}
packages: dict[str, str] = {}
stop = threading.Event()
```

The `executor` runs the slow work. The `running` dict maps each call's `tool_use_id` to its future, and `packages` maps that same ID to the package name. The `stop` event lets the program interrupt a run. The name is stored separately because it goes into the result when a call fails or the program stops it, so the message tells Claude which package was affected.